Whether a skill's instructions get followed is decided by the model rather than by the host application around it. A model that cannot tell a remotely served skill from a local one has no way to treat the remote one as untrusted input. Hosts therefore label every Agent Skill served over the Model Context Protocol (MCP) with its originating server at the moment the content enters context, and they never pass it off as a local filesystem skill. Both obligations are MUST-level requirements of the MCP Skills Extension, SEP-2640, which was created on 2026-04-23 and reached Final status.